In a phone-menu builder for small businesses, Claude inserts a stretch of hold music through a custom tool that the developer called `wait`. Now the developer wants slow voice-prompt generation to run in the background and hopes the existing tool covers the pausing.

It doesn't. Async tools on the Claude API, for models that support them, rely on the platform's wait tool, which lets Claude wait for a slow call's result. A custom tool named `wait` doesn't count as that tool, and `tools` can't hold both.

The developer should give the hold-music tool another name, for example `insert_hold_music`, and route that new name in the dispatcher. Then the wait tool can be declared:

```json
{ "type": "wait_20261101", "name": "wait", "max_wait_seconds": 600 }
```

From then on, a call named `wait` is a request to wait for results, and the application has to answer it.